A technical founder of an inventory-forecasting startup has never run marketing or sales, and he fears that reaching big buyers means hiring a large department. Anthropic's Founder's Playbook, its guide to building an AI-native startup, covers this under the go-to-market (GTM) function, the dedicated growth engine that carries a product to new and broader audiences. A legitimate GTM motion, the guide says, requires establishing new systems and processes and also creating a brand voice and story for talking about the product. At the Scale stage that story is needed to reach individual new users as well as entire audiences like investors and enterprise buyers. On size, the guide says the GTM function doesn't have to be large to be effective, and that the same AI infrastructure that built the product can bootstrap bringing it to market.